A developer who maintains a code-review assistant is tightening its container setup. He wants each container to carry only a credential for its own session, but the image was built a while ago and he doesn't know whether the software in it is recent enough.

With self-hosted Claude Managed Agents (beta), the worker inside a sandbox can authenticate using only the work item's secret, the value that Anthropic issues for a session. Running on the secret alone, with no environment key, takes one of these versions or later:

| Worker | Minimum version |
| --- | --- |
| `ant` CLI | 1.32.0, or 1.33.0 to use memory stores |
| Python SDK | 1.5.0 |
| TypeScript SDK | 0.125.0 |
| Go SDK | 1.72.0 |

The requirement applies to the worker in the sandbox, so the version to check is the one in his image. If the assistant uses memory stores with the CLI worker, 1.32.0 is too old.